After finishing the quiz on prompt evaluation, a learner in Claude Academy's "Claude with Google Cloud's Vertex AI" course moves on to writing prompts. Four techniques each get a lesson: being clear and direct, being specific, giving a prompt structure with XML tags, and supplying examples. The module that holds these lessons is titled "Prompt engineering techniques."